Each `tool_use` block that Claude sends through the Messages API must be answered with a result, even when the MCP (Model Context Protocol) call is rejected. The client in the Python "Build an MCP client" tutorial treats a rejection as the model's mistake to correct, so it reports the failure to Claude and lets the query go on. Its answer carries the matching `tool_use_id` and an error flag:

```python
{
    "type": "tool_result",
    "tool_use_id": tool_use.id,
    "content": f"Tool call {tool_use.name} failed: {error}",
    "is_error": True,
}
```

In MCP Python SDK 2.4.0 or higher, the `error` caught from `call_tool` here is an `MCPError`.